**Worked example: preparing and sending a contract with Lumin in Claude**

Suppose that a consultant keeps a standard services contract as a template in Lumin and has a new client to sign. The consultant connects the Lumin plugin, which is listed on the Claude marketplace at claude.com/marketplace/plugins/lumin. Connecting it makes it possible to create an agreement, send it out for signature and follow it to completion, all from a Claude chat.

**Producing the document.** Two routes are open. Claude can draft a contract, or it can generate the document from one of the consultant's Lumin templates. Because a template already exists, the consultant picks the second route. The plugin lists three template tools:

- `lumin_get_templates`
- `lumin_get_template_details`
- `lumin_generate_document_from_template`

**Sending it.** The consultant wants the client to sign first and to countersign afterward, with both signatures in by the end of the month. Claude can send a signature request with a signing order, which sets who signs in what sequence, and with a due date. The tool list includes `lumin_send_signature_request_from_template`, which sends a signature request from a template.

**Working with agreements.** Apart from its template and signature-request tools, the plugin has two tools named for agreements: `lumin_post_agreement` and `lumin_get_agreement_file`.

The consultant's message to Claude might read: "Use my services contract template in Lumin. Send it for signature with the client first and me second, due at the end of the month."